**Q: List installation settings for one plugin, Anthropic Go SDK. Which call?**

A: The call is `client.Organization.Plugins.InstallationSettings.List` in anthropic-sdk-go. Give it a context, the plugin ID as a string, and an `anthropic.OrganizationPluginInstallationSettingListParams` query. It sends GET /v1/organizations/plugins/{plugin_id}/installation_settings and returns `*pagination.PageCursor[anthropic.PluginInstallationSetting]`, a cursor-paginated result of that plugin's installation settings, together with an `error`. The string argument of `List` is the plugin ID, whereas the sibling methods `Update` and `Remove` on the same sub-resource take a target string in that position.

```go
// client is your SDK client; ctx is a context.Context
settings, err := client.Organization.Plugins.InstallationSettings.List(
	ctx,
	pluginID,
	anthropic.OrganizationPluginInstallationSettingListParams{},
)
```